Cache hits vanish on one particular turn in a language-tutoring app built on the Claude Messages API. The developer traces it to a routine that rewrites the top-level `system` field whenever a learner moves up a level mid-lesson.

The cause is position. The top-level `system` field sits ahead of every message, which makes it a good home for instructions known at the start: it belongs to the stable prefix that prompt caching reuses, so later turns hit the cache. An edit to it changes the very beginning of the prompt, and the cache for everything after it is invalidated. That makes it a poor place for instructions that only come up partway through a session.

The developer can keep `system` fixed and, on a model that supports mid-conversation system messages such as claude-sonnet-5-6, append a `{"role": "system"}` message to `messages` when the level changes.